A new `values.yaml` is required on Helm when the compromised Claude Enterprise MCP tunnel you are replacing carried the banner "This is a beta tunnel." The research preview used chart 2, and chart 3 rejects that chart's values and images. Docker Compose has a parallel rule with a different reason: set up in a new directory, since the previous `.env` may contain the old token or key.